**Is catching stream errors enough to detect a cutoff?**

*Experienced Rust dev here. My Claude Managed Agents client (beta) retries whenever `try_next()` returns an error on a session's SSE (server-sent events) stream. Have I covered early disconnects?*

Only half of them. The stream can be cut short in two ways before the agent's turn is over: `try_next()` can fail, or the stream can simply end. In the second case a `while let Some(event) = stream.try_next().await?` loop exits with no error at all, and your retry never fires.

Send both cases down the same recovery path. With `events` as `client.beta().sessions().events()`, reopen the stream using `events.stream(&session.id)`, catch up from the session's history using `events.list(&session.id).auto_pager()`, and skip the event IDs that you have already handled.